**`max_tokens` as a backstop**

`max_tokens` is the Claude API parameter that caps the tokens in one response. The API enforces it from outside the model, which cannot see the cap and so cannot pace itself to it. For that reason it is a backstop and not a knob for tuning latency. Advice on reducing latency sometimes proposes `max_tokens` as an output limit; even then, treat it purely as a safety stop and set it above what healthy tasks need.